**What kinds of problems does the Zoom plugin's macOS troubleshooting guide cover?**

The macOS Meeting SDK troubleshooting guide in the Zoom plugin for Claude, which lives under `partner-built/zoom-plugin` in the `anthropics/knowledge-work-plugins` GitHub repository, sorts common issues into four categories. They are join/start flow errors, delegate callback gaps, custom UI regressions and version drift. Each category comes with a short list of checks. The first has you validate signatures, meeting identifiers, passcodes and the host token. The second concerns registration order and keeping objects strongly referenced. The third isolates faults in a custom interface layer, and the fourth has you re-run feature tests and look for renamed or newly required interfaces.